JSON crosses the boundary twice in a Claude tool call: parameters come in, and a result goes out. A Java application using the Anthropic Java SDK's beta types can work with plain objects in both directions. The outgoing object can be as small as this:

```java
static class Weather {

    public String temperature;

    public Weather(String temperature) {
        this.temperature = temperature;
    }
}
```

Handing such an object to Claude is the job of `BetaToolResultBlockParam.Builder.contentAsJson(Object)`. Turning the incoming parameters into an instance of the tool-defining class falls to `BetaToolUseBlock.input(Class<T>)`.